Looking on GitHub for the project behind `pip install anthropic`? The repository name differs from the package name. The package, which provides synchronous and asynchronous clients for calling the Claude API from Python, is the Anthropic Python SDK, and it lives under the `anthropics` account in a repository called `anthropic-sdk-python`. The full URL is https://github.com/anthropics/anthropic-sdk-python.